A developer at a travel booking company wants to try a different model on one itinerary-planning conversation. She worries that the experiment will change the agent that every other customer talks to, so she has been creating a throwaway copy of the agent for each trial.

Claude Managed Agents makes the copies unnecessary. An agent is a persisted, versioned configuration, and a session is one stateful interaction with it. Creating the session with the `agent_with_overrides` form replaces parts of the configuration for that session alone. Such overrides are session-local: the agent resource is not modified, and no new agent version is created.

With the Python SDK's beta client:

```python
session = client.beta.sessions.create(
    agent={
        "type": "agent_with_overrides",
        "id": agent.id,
        "model": "claude-opus-5-6",
    },
    environment_id=environment_id,
)
```

This session runs on `claude-opus-5-6`, while the stored agent keeps its own model and its current version number.